**Why an Enterprise user may lack dynamic workflows in Claude Code**

A user loses access to Claude Code dynamic workflows (large engineering tasks run in a single session) if either the managed settings or the custom role permissions disable them, since the stricter of the two wins for each person. The managed setting is `"disableWorkflows": true` in `managed-settings.json`; it covers the whole organization both before and after June 8, 2026. The role control works per group on Enterprise plans with custom roles and reaches only members with the "Custom" role. Owners also get a Workflows toggle for everyone after June 8, 2026, found in Organization settings > Claude Code.